# How streamed structured outputs arrive from the Claude API

Structured outputs make Claude's responses follow a schema that you supply. The name covers two features: JSON outputs, set with `output_config.format`, control the format of the response, and strict tool use, set with `strict: true` on a tool, validates tool names and inputs. Both can be streamed, and each has its own delivery pattern.

For JSON outputs, the unit of delivery is one key together with its value. In a contact object with `name`, `email` and `plan_interest`, those pairs come through one after another. A long string value gets finer treatment: once its first 200 bytes have passed, the remainder usually comes word by word.

Several kinds of value are exceptions and can arrive whole:

* a list whose items are strings or numbers
* a string that the schema constrains with `enum`, `const`, `format` or `pattern`
* a long string of any kind, when the request runs on Claude Models on Google Cloud (Google managed) or Amazon Bedrock

The third exception depends on the platform and not on the schema, so the same schema can stream differently in different deployments.

Strict tool inputs have two possible patterns. The input may be sent in full at the end of the call, or it may be sent parameter by parameter. A client that displays tool arguments has to handle both.

Receiving pieces does not establish that the output is complete, because a refusal or the token limit can end a response early. The stop reason, which says why the response ended, is carried in the `message_delta` event of the stream. Read it there before passing the output to other code.